For processing ATAC-seq samples listed in `samplesheet.csv` against the `GRCh38` genome with a read length of 50, a single Nextflow command is enough. It selects the `docker` profile, fixes the pipeline release at 2.1.2 and places everything in a folder called `results`:

```bash
nextflow run nf-core/atacseq -r 2.1.2 -profile docker \
    --input samplesheet.csv --outdir results --genome GRCh38 --read_length 50
```

The bio-research plugin (anthropics/knowledge-work-plugins) lists this command as the minimal run of nf-core/atacseq.